A chief of staff at a publishing company skims Claude's product updates each week and forwards each one to the team it concerns. One update is titled "Compliance API transcripts of Microsoft 365 sessions are now generally available," and she needs to decide who should read it and which kind of account it is aimed at.

The labels on the Claude changelog entry answer both questions. Its account type is Enterprise, its departments are Security and Legal, and its product is Claude. She therefore sends it to the heads of security and legal, noting the Enterprise label.

Her forwarding note summarizes the content: the Compliance API's local session endpoints are generally available for Claude for Microsoft 365 sessions in Excel, PowerPoint, Word, and Outlook, so retention and review can be built on them alongside Cowork and Claude Code.